**Q: Two Claude API beta headers in our config both end in 2025-05-14. One is for tool streaming. What does the "interleaved" one do, and is it the same feature?**

They are separate features. The header `interleaved-thinking-2025-05-14` enabled interleaved thinking, which launched in beta on May 22, 2025. Interleaved thinking lets Claude think in between tool calls, so in a task that searches a database and then calls a second tool, Claude can think after the first call and before the next.

The other header, `fine-grained-tool-streaming-2025-05-14`, belonged to a beta launched on June 11, 2025, which streamed tool use parameters without buffering or JSON validation. One header concerned when Claude thinks, and the other concerned how tool parameters are delivered.